Claude Science, which adds scientific research tools to Claude, is in beta and requires one of five plans: Pro, Max, Ultra, Team or Enterprise. Having an eligible plan doesn't guarantee access. Some Enterprise organizations can't get it yet, and neither can organizations whose data and compliance configuration isn't supported yet. On Team and Enterprise plans, an Owner turns it on once it is available for the organization.